**Q: I'm curious how a facility manager in Burkina Faso uses the International Rescue Committee's dashboard. Presumably they upload patient records to Claude over the internet and get charts back?**

That is not how it works. In the International Rescue Committee (IRC) workflow, staff drag and drop their facility's Excel file into a lightweight HTML dashboard, built with Claude, on a local basis. No connectivity or coding is required. What they load is aggregate facility data, not individual patient records, and that data is not sent externally or stored on Claude's servers. Kristy Crabtree, the IRC's global lead of technology for programs, described it as "a super light file that I can send to a facility manager," adding, "No connectivity needed."